Halfway through a bootcamp workshop on building a comic-script formatting agent, a student asks whether eligibility labels change if the agent is stripped down to opening and editing files. The instructor, who wrote the sample app, had been guessing that each piece of the product is rated separately.

For HIPAA, the US health-information law, there is one answer. The sample runs on Claude Managed Agents, a beta feature requiring the `managed-agents-2026-04-01` header, and Claude Managed Agents is not eligible for HIPAA. That status applies to all of its sub-features. The agent toolset, meaning built-in tools such as `read`, `edit`, `bash` and `web_search`, is covered along with the rest.

Turning tools off in the agent configuration narrows what the formatter can do, but it leaves the status unchanged. The instructor corrects her answer: no Claude Managed Agents sub-feature is HIPAA eligible.